One connector may be labeled `mcp-atlassian` in one source, `atlassian_MCP` in another, and `Atlassian MCP server` in a third. When looking for that connector in Claude Enterprise adoption data, match on `atlassian`, since all three labels are reported under that name. The merging is connector name normalization, which the Claude Enterprise Analytics API applies in its connector usage endpoint.